Tomás is building a small internal form where colleagues type the ID of an encryption key record and see its details. He needs to know where the typed value goes in the request and how long the input box should allow it to be.

His form calls the Claude API's Get External Key endpoint, a beta organization endpoint that retrieves one external key config (a CMEK key record belonging to the caller's organization). It has exactly one path parameter, `external_key_id`. The value is a string, the ID of the External Key, and its maximum length is 2048. It goes into the URL path itself:

```
GET /v1/organizations/external_keys/{external_key_id}
```

With a sample ID filled in, the path reads `/v1/organizations/external_keys/ekey_01SDCCSbTxrXDpWc1phhtcfK`. Tomás treats the field as text and caps it at 2048 to match the parameter's `maxLength`.